Get Federation Rule and Update Federation Rule are the beta Claude API operations that read and change a single federation rule, identified by `federation_rule_id` in the path:

```
GET /v1/organizations/federation_rules/{federation_rule_id}
POST /v1/organizations/federation_rules/{federation_rule_id}
```

Get uses `GET`, and Update uses `POST` on that same path. Both require an OAuth access token with the `org:admin` scope, and Admin API keys are not accepted for either one.